**Lookup by action: who holds which grant on an EFS bucket**

Someone auditing an Enterprise Frontier Safeguards (EFS) customer-held Amazon S3 bucket often starts from an action rather than a role. This table covers three of Anthropic's retained-data roles as the Terraform setup defines them. Every folder named also has a `safeguards-data/` counterpart with the same grant.

| Action | `ingest` | `read` | `maintenance` |
|---|---|---|---|
| `s3:PutObject` | `slab/`, `media/` | no | `slab/`, `media/`, `slab-manifest/` |
| `s3:GetObject` | no | `slab/`, `media/`, `slab-manifest/` | those three, plus `inventory/` |
| `s3:GetObjectVersion` | no | the same three | the same three |
| `s3:DeleteObject` | no | no | the same three |
| `s3:DeleteObjectVersion` | no | no | no |
| `s3:ListBucket` | no | by `s3:prefix` | retention and inventory prefixes |
| `kms:Decrypt` | yes | yes | yes |
| `kms:GenerateDataKey` | yes | no | yes |

Several details do not fit the grid. The KMS grants name only the key that the file creates, and a `kms:ViaService` condition confines them to calls through S3. `ingest` may abort multipart uploads and list their parts, yet it has no access to `slab-manifest/`. `read` also lists versions, under the same prefix condition. `maintenance` reads the bucket configuration and holds `s3:ListBucketMultipartUploads`, a call Anthropic did not make when the file was written; the grant exists so that a later use needs no update.

None of these three roles writes the inventory reports. Four daily Parquet inventories of all object versions (`anthropic-slab`, `anthropic-media`, `anthropic-safeguards-slab`, `anthropic-safeguards-media`) are delivered by `s3.amazonaws.com`. The statement `S3DeliversInventoryReports` accepts those writes only when the source account and source ARN are the bucket's own and `s3:x-amz-acl` is `bucket-owner-full-control`.